**Q: Which judgment calls does the claude-for-legal privilege log skill refuse to settle, and what happens to those entries?**

The privilege-log-review skill in Anthropic's claude-for-legal litigation-legal plugin names four subjective tests: dominant purpose, reasonable contemplation, common-interest scope, and waiver by later sharing. When a call turns on any subjective test, Claude is instructed to keep the privilege designation on and flag the entry, marked ✅ + ⚠️ for privileged and flagged.

In practice, dominant purpose asks whether in-house counsel gave legal or business advice. Reasonable contemplation concerns whether pre-litigation work product was made in contemplation of litigation. Common interest arises when a third party is present, and the waiver test when later-share history is ambiguous. The skill's reasoning is that "Under-designation waives; over-designation is correctable."